A junior lawyer at a catering company has limited goodwill left with a supplier and wants to know which smaller points deserve a fight. The two lower severity levels in the vendor-agreement-review skill of Anthropic's commercial-legal plugin guide that choice.

🟡 Medium means "Push in first round; accept if it's the last open item." It covers a term that falls inside the playbook's fallback range, the positions her team has accepted before, but stops short of the team's standard position. 🟢 Low means "Note it, don't spend capital." It covers a term the playbook explicitly tolerates, or a purely stylistic deviation.

In practice she raises the Medium items in her first markup and can concede one if nothing else remains open, while the Low items are only noted. Both ratings are measured against her team's own playbook.